Jamal, an account manager, posts that one customer's invoices fail to export. He needs an explanation he can relay without engineering jargon, and he has watched such reports go quiet before.

Ticket triage in Anthropic's claude-tag-oncall plugin handles this. It is part of the `incident-investigate` skill and runs in the monitoring channel, or wherever someone asks. When a person reports a customer problem, Claude finds the root cause from that customer's own failing case and explains what went wrong in plain language the reporter can pass on. It drafts the customer-facing reply, the fix, or both, for a person to review and send.

Claude then follows the thread to closure. It nudges the thread when it goes quiet, and once the fix is verified it closes the loop with the reporter, here Jamal.